A solar installer plans a long-running assistant that gathers roof measurements, compares panel layouts and drafts a proposal, reasoning as it goes. The team has settled on Managed Agents and now has to pick a platform from the accounts it could open.

Thinking, Claude's reasoning before it answers, is always on in Managed Agents. It is listed as available there, for all models, on three platforms: the Claude API, Claude Platform on AWS and Claude Models on Google Cloud (Anthropic managed). Four other platforms list thinking through the Messages API only: Amazon Bedrock, Amazon Bedrock (bedrock-runtime), Claude Models on Google Cloud (Google managed) and Microsoft Foundry.

The team should choose one of the first three for this design. If it prefers one of the other four, the listed route to thinking is the Messages API, where all models support it and requests carry a `thinking` field.